One duty stays with your application after it adopts a tool runner or environment worker (Python SDK 2.16.0, TypeScript SDK 1.16.0, Go SDK 2.17.0 or later) for Claude Managed Agents custom tools. The helper acts on each call's permission outcome in this beta feature, yet it does not approve or deny calls that are waiting on you. For each call whose `evaluated_permission` is `ask`, your code has to send a `user.tool_confirmation` event with `result` set to `"allow"` or `"deny"`.